An operations director wants a readable record of how her plant has been configured, and she wants to be sure the labour rate and margin figures aren't printed on it.

The config profile page produced by the `onboarding` skill of the Claude for Manufacturing plugin is that record. It is an HTML artifact in the house style defined by `shared/artifact-style.md`, and it serves as the plant's own readable record. For each commercial rate it shows the state (for example, not set), who gave it and the date. It never renders a rate value.

If she spots something out of date, editing the page is the wrong fix. The page is a rendering of the `## Plant context` memory block, which is the authoritative configuration, and it is regenerated rather than hand-edited.